**Quick review, please: `description: Processes data`. Good enough for an Agent Skill?**

It's too vague. `Processes data` is one of the descriptions to avoid, along with `Helps with documents` and `Does stuff with files`. The `description` field is what makes Skill discovery possible, and a good one covers two things: what the Skill does, and when Claude should use it, meaning specific triggers or contexts. It should also include key terms.

Compare your line with this one for a PDF Processing Skill:

```yaml
description: Extract text and tables from PDF files, fill forms, merge documents. Use when working with PDF files or when the user mentions PDFs, forms, or document extraction.
```

The first sentence lists concrete capabilities, and the second names the situations and words that should trigger the Skill.